**`query_source` `"subagent"` in Claude Code metrics**

`query_source` with the value `"subagent"` is the filter to apply to Claude Code's OpenTelemetry token counter and cost counter metrics when totaling subagent tokens or cost. This approach replaces summing the `claude_code.subagent_completed` event, whose `total_tokens` covers only a subagent's final request. One caveat applies: the `"subagent"` category also includes requests from agent-based hooks, and those hooks emit no subagent event.